An engineer at a concert ticketing company is choosing among the three implementations in Claude for commerce, the open-source blueprint for shopping and merchant agents. She prefers the Claude Managed Agents version, but her company sends all of its model traffic through Amazon Bedrock.

Those two wishes pull in different directions. The Claude Managed Agents path of the blueprint runs on the Claude API. The Messages API path and the Claude Agent SDK path are the ones that also run on Amazon Bedrock, Claude Models on Google Cloud (Google managed), Microsoft Foundry, or your own gateway.

She therefore has a choice to make before writing code. To stay on Bedrock, she builds the ticketing agents on the Messages API or the Agent SDK runtime. To use Claude Managed Agents, she runs that path on the Claude API. The blueprint includes a working implementation of both agents on each path.